Partway through connecting an AWS account in Anthropic's Verification Portal, the admin of a food-truck bookkeeping tool learns that the account is already attached to a different Anthropic organization, one that a former teammate set up.

In the Amazon Bedrock setup for zero data retention (ZDR) for end customers, the next move depends on where the user profiles live. These are the profiles whose IDs you send on requests for the end customers you offer ZDR to. If the other organization holds them, request access in AWS again and sign in to that organization this time. If it doesn't, contact the Anthropic account team, since you can't unlink an AWS account yourself.

The account team is also the contact for a second problem at this step: a portal that doesn't show the **Platform Zero Data Retention terms**.